Two services at Gustavo's company process results from helper agents. A teammate's code reads a credit-related entry in the token usage data, but when Gustavo copies the line into his own service, that entry isn't available. His project pins an older package version.

The entry is `usage.fallback_credit` on `AgentOutput`, the subagent result returned by the TypeScript Agent SDK's `Agent` tool. It requires TypeScript SDK v0.3.285 or later, which bundles Claude Code v2.1.285, so Gustavo needs to move `@anthropic-ai/claude-agent-sdk` to at least that release.

```typescript
import type { AgentOutput } from "@anthropic-ai/claude-agent-sdk/sdk-tools";

function logFallbackCredit(out: AgentOutput) {
  if (out.status !== "completed") return;
  if (out.usage.fallback_credit !== undefined) {
    console.log(out.usage.fallback_credit);
  }
}
```

The field is declared `fallback_credit?: unknown`, so it is optional even after the upgrade. It sits inside `usage`, which exists on the `"completed"` variant and is filled from the subagent's final API request.